**asset-comps: the landscape research target**

The asset-comps skill in Anthropic's anthropics/life-sciences repository treats the treatment landscape as a single research item in its Research phase, covered once rather than per competitor. The landscape item includes what the current standard of care (SOC) achieves, including the share of patients reaching treatment goals; unmet needs; approved and in-development combinations; and why withdrawn or failed programs stopped.